Suppose you want only the pending and the banned user profiles in your organization, leaving out the unrestricted and restricted ones. On the Claude API's beta endpoint `GET /v1/user_profiles`, you give the status filter twice, once per value, and a profile is returned if its `enforcement_status` matches either one. That filter is the query parameter `enforcement_status[]`, and it accepts `unrestricted`, `pending`, `restricted` or `banned`. It does not work with the beta header `user-profiles-2026-09-04` or older ones, which cause an `invalid_request_error`.

```
GET /v1/user_profiles?enforcement_status[]=pending&enforcement_status[]=banned
```